The Model Hardware Standard (MHS), a shared specification that Anthropic released as a research preview on Aug 27, 2026, lets AI agents run several lab and manufacturing instruments in parallel. Microscopes, liquid handlers and robotic arms are the examples Anthropic lists. The announcement comes with a warning, stated for Claude without naming a model version: "Claude's spatial and physical reasoning has limits that still require expert oversight."